**I was told to always `continue` on `requires_action`. Now my self-hosted session hangs forever with no tool call pending. How do I get it moving again?**

"Always" is too strong for self-hosted sandboxes in Claude Managed Agents. When the session is idle with `requires_action` and has no tool confirmation or custom tool call left to answer, the worker failed its claimed work item, typically on a memory-store mount error. Stop waiting and take three steps: surface the failure, fix the worker host, then send a `user.interrupt` event to re-queue the work. In the TypeScript SDK's beta sessions API, the last step is:

```ts
await client.beta.sessions.events.send(session.id, {
  events: [{ type: 'user.interrupt' }],
})
```

When a call is actually pending, answering it and continuing is still correct.